An identifier, a title, an address, and an active flag are what Claude's browser use tool expects to learn about a tab. After loading a page for a `navigate` call, your application puts those values (`tab_id`, `title`, `url`, `active`) in a `tabs` array within the `tool_result` content:

```json
"content": [
  { "type": "text", "text": "Navigated to https://example.com/docs" },
  {
    "type": "browser_state",
    "tabs": [
      { "tab_id": "tab-1", "title": "Documentation", "url": "https://example.com/docs", "active": true }
    ]
  }
]
```

The content block carrying that array has the type `browser_state`.